The `ai-readiness` skill in Anthropic's anthropics/financial-services repository puts three gate questions to each portfolio company. Is the data there, meaning a clean input such as a customer list, invoice feed or contract repository, without a 6-month data project first? Is there an owner, someone on the management team who will drive it and not a sponsor who will "support" it? Can it be piloted in 30 days, with one team, one workflow and off-the-shelf tooling? Three yes answers give "Go". Any no gives "Wait", with a note on what unblocks it.